**There's a `user.custom_tool_result` error in my stream that my code never sent. Who wrote it?**

Likely the server, closing a call. In Claude Managed Agents (beta) with async tools, the server closes a call by writing a result whose `is_error` is `true` (`isError` in Java and PHP, `IsError` in C# and Go). The event type follows the kind of tool:

| Tool | Event |
| --- | --- |
| Built-in | `agent.tool_result` |
| MCP | `agent.mcp_tool_result` |
| Agent's custom tool | `user.custom_tool_result` |

Sending your own answer afterward changes nothing for that call. The thread can still move to `running` and then back to idle, so don't read that status change as proof that your answer was used.